An advisory refresh is the Anthropic SDK's early attempt to replace a cached Workload Identity Federation access token, the short-lived Claude API token obtained by exchanging an identity provider's JWT. It fires at expiry minus 120 seconds and consists of a new token exchange. Should the token endpoint be unreachable at that moment, the SDK carries on with the cached token, which stays valid for roughly 90 more seconds. For a 600-second token, the attempt falls 480 seconds into its life.